**Briefing: Redacta in four questions**

*What is Redacta?*
Redacta is a plugin for pseudonymising patient identifiers and PII (personally identifiable information) in text, meaning that it swaps them for stand-in tokens, and for restoring them again. Its listing is on the Claude marketplace at claude.com/marketplace/plugins/redacta, where it is offered with an "Add to Claude" link.

*Where does the processing happen?*
It happens on-device. The listing makes three claims about data handling: all processing takes place locally in the server process, the plugin makes no network calls, and it stores nothing. The summary line puts the consequence briefly: "on-device, nothing leaves your machine." These statements are the listing's own description of the plugin.

*Does it have a special mode?*
Yes. Redacta includes a HIPAA Safe Harbor mode, which the listing names as one of the plugin's features.

*Which tools does it provide?*
There are three, and their exact names are:

- `redact`
- `reinstate`
- `self_check`

*Summary for a reader evaluating the plugin*
Redacta is an on-device pseudonymisation plugin with three tools, a HIPAA Safe Harbor mode and the ability to restore what it replaced. By its listing's account, it sends nothing over the network and keeps nothing in storage.